**Claude Agent SDK: hosted service or not?**

*I saw that it handles tool execution and figured that meant Anthropic runs it somewhere.*

Not hosted. The Claude Agent SDK provides the agent loop (the cycle that moves an agent through its task) and tool execution, but both run in a process that you operate.

That combination is why it sits between the other two ways of building with Claude. On one side is the Messages API, where you write the loop yourself and run your own tools and infrastructure. On the other is Claude Managed Agents, which is the hosted option you were picturing: there, Anthropic hosts the agent loop, tool execution and runtime for you.